Inside a retry's `usage` object, fallback credit works as a one-for-one move. This Claude Platform beta applies when a refused request is retried on another model with a credit token. For a credit of 100,000 tokens, the two fields change like this:

```
cache_creation_input_tokens   lower by 100,000
cache_read_input_tokens       higher by 100,000
```

Billing is the only thing affected. The fallback model's cache is still written, and the next turn on that model can read it.